An online furniture store is moving its product-description writer from Cloud Run to Google Kubernetes Engine (GKE). The service already signs in to the Claude API with its Google identity, and the migration lead has budgeted time to rewrite the token-fetching code and design a new Anthropic configuration.

The sign-in uses Workload Identity Federation (WIF), which exchanges a Google-signed identity token for a short-lived Claude API access token, and that work can come off the plan. Once GKE Workload Identity is enabled and the Kubernetes service account is bound to a Google service account, the GKE metadata server returns the same kind of token as Cloud Run and Compute Engine. The issuer is still `https://accounts.google.com`, the `email` claim is the same, and so is the fetch URL:

```text
GET http://metadata.google.internal/computeMetadata/v1/instance/service-accounts/default/identity?audience=https://api.anthropic.com&format=full
Metadata-Flavor: Google
```

Anthropic is configured exactly as for Cloud Run, with one Google issuer covering both environments.